# Troubleshooting web tools on self-hosted Claude Managed Agents

These entries cover the `web_search` and `web_fetch` tools, which let agents on a self-hosted Claude Managed Agents server search the web and read pages.

## Every turn fails after web tools were enabled

If the server uses a model gateway, suspect it first. When a gateway rejects the web tool definitions, all turns fail for agents with the default toolset. Ask the gateway's owner whether both definitions are passed along unchanged to a provider that runs them.

## The agent does not fetch a URL it was given

Look at where the URL appears. Agents fetch a URL only when it comes from a user message, a custom tool result, a search result, or a fetched page. A URL found only in a system prompt, a file, or an MCP tool result does not qualify. Send the URL in a user message.

## The server refuses to save an agent

Compare the agent with the server-wide limits: `web_tools.allowed_domains`, `web_tools.blocked_domains` and `web_tools.max_content_tokens`. The server does not save an agent that conflicts with them. A typical case is an agent that lists a domain that the server doesn't allow. Change the agent so that it fits. Agents saved before the limits were added should be updated before you start sessions with them.

## An agent read a site that the sandbox network rules block

This is expected. Searches and fetches are executed by the inference provider, outside your sandboxes, so sandbox network rules don't govern them. Use the server's domain settings or the agent's own web restrictions to limit which sites it reads.